The bolna connector, which lets Claude manage agents on the Bolna voice AI platform, exposes nine tools:

```
create_agent
delete_agent
get_agent
get_execution
get_user_info
list_agent_executions
list_agents
list_batches
update_agent
```

Three of them, `create_agent`, `update_agent` and `delete_agent`, match the connector's write actions of creating, updating and deleting an agent. The other six have names beginning with `get_` or `list_`.